The master check in the 3-statement-model skill, from Anthropic's financial-services GitHub repository, aggregates the status of every check category into one result. It reads "✓ ALL CHECKS PASS" when all of them pass and "✗ ERRORS DETECTED - REVIEW BELOW" when any fails. For errors, the skill gives a five-step debug workflow: scroll to the red-highlighted sections, identify which check category has failures, investigate on the relevant source tab, fix the underlying issue, and return to the Checks tab to verify resolution.